**Okta side is done. Where in the Claude Console do I hook it up, and which provider option do I choose?**

Open the Workload identity page at `platform.claude.com/keys/workload-identity`, click **Connect workload**, and select **Custom OIDC**. That is the option to use for Okta with Workload Identity Federation.

The wizard creates three resources for you. It registers the federation issuer, creates a service account, and creates a federation rule. Have your Okta custom authorization server URL ready for the issuer, which uses discovery mode, and the service app's Client ID ready for the rule.

If you prefer not to use the wizard, you can send the same values to the Admin API. Either way, the issuer and rule settings are identical.